# Code review: wait handling in a Python agent loop for Claude async tools

The agent calls the Messages API directly with `claude-opus-5-6` and uses async tools, where a slow custom tool call first gets a `status: "running"` result and its outcome follows later. Claude calls the wait tool to pause for that outcome. In the submitted code, `CUSTOM_TOOLS` holds the team's own definitions, one of which is a retry-delay tool named `wait`, and `jobs` tracks running work.

```python
WAIT = {"type": "wait_20261101", "name": "wait", "max_wait_seconds": 300}

def build_tools(jobs):
    return CUSTOM_TOOLS + ([WAIT] if jobs else [])

def hold_wait(jobs):
    jobs[0].done.wait()  # the API stops us after 300 seconds
```

**Conditional declaration.** `build_tools` adds `WAIT` only once a job exists, which changes `tools` partway through the conversation. The prompt cache is invalidated, and earlier thinking blocks can be affected. Return `CUSTOM_TOOLS + [WAIT]` from the first request onward.

**Name collision.** The retry-delay tool is not treated as the wait tool, and the two can't appear together in `tools`. Rename the custom one to something like `retry_delay`.

**Empty job list.** After the first fix, `claude-opus-5-6` can call `wait` in any response, whether or not something is running. `jobs[0]` then raises an `IndexError`, and the call never gets an answer. Handle the empty case and still reply, because answering wait calls is the application's job.

**Wrong comment about the limit.** The API informs Claude that the maximum is 300 seconds and leaves enforcement to us. As written, the hold has no bound. Pass a timeout no greater than `WAIT["max_wait_seconds"]` to `done.wait()` so the application applies the limit.